# Worked example: tracing a compound interest question

Suppose a user asks what $10,000 becomes at 5% for 10 years with monthly compounding. This trace shows how the Python loop in the Claude Cookbook recipe "Tool search with embeddings" (November 24, 2025) would handle one possible sequence of responses. The loop gives Claude `tool_search`, a meta-tool for finding other tools.

**Turn 1.** A response arrives, and the loop first records it:

```python
messages.append({"role": "assistant", "content": response.content})
```

Only then does it read `response.stop_reason`. Assume the value is `"tool_use"` and the content holds a `tool_search` call with input `{"query": "compound interest"}`. The required `tool_input["query"]` is present. No `top_k` was supplied, so `tool_input.get("top_k", 5)` yields 5, and the loop calls `handle_tool_search("compound interest", 5)` to obtain the tool references.

**Turn 2.** Assume another `"tool_use"` response, with a `text` block followed by a `tool_use` block. Iterating over `response.content`, the loop prints the text and then reads `block.name` (`calculate_compound_interest`), `block.input` and `block.id`. The demonstration function `mock_tool_execution` computes this tool's answer from the inputs:

```python
n_map = {"daily": 365, "monthly": 12, "quarterly": 4, "annually": 1}
n = n_map.get(frequency, 12)
final_amount = principal * (1 + rate / 100 / n) ** (n * years)
```

The JSON string it returns has `final_amount` 16470.09 and `interest_earned` 6470.09. It goes into a `tool_result` whose `tool_use_id` equals `block.id`. Had the call been to `get_stock_price`, `convert_currency` or `get_market_news`, the data would have been random or placeholder values, and an unrecognized name would have produced `"status": "executed"`. Production code replaces the mock with real APIs or services.

**Turn 3.** With `stop_reason` equal to `"end_turn"`, the loop stores the response, prints its text blocks as the final answer and stops.